An organization owner in Claude for Government may need to know how many seats of a given seat tier are already taken and how many the organization has in total. That comparison is found in the organization admin area, on the **Seats** page. For each seat tier, it sets the number of seats held by the organization beside the number currently assigned to users. Organization owners are its intended audience, and nothing can be edited there because the page is read-only.